**Too many categories or too much variety? Comparing two fixes for an overloaded Claude prompt**

A single Claude API prompt for routing support tickets can run short of room for examples in two different ways, and each has its own remedy. Both remedies go beyond standard prompt engineering and guardrail strategies and are meant for complex scenarios.

| | Taxonomic hierarchy | Vector database retrieval |
|---|---|---|
| Signal | 20 or more intent categories | Highly variable support requests |
| Cause | Required examples grow with the number of classes, which can make the prompt unwieldy | One prompt can struggle to hold enough examples to cover the variety |
| Mechanism | A mixture of classifiers arranged in levels | Similarity search over a dataset of examples |
| What the prompt gets | A different prompt for each parent path | The most relevant examples for the query |

An intent is the category assigned to a ticket, and a parent path is the branch of broader categories that leads to it.

Take a company with 30 intents whose customers write in fairly predictable ways. Its trouble is class count, which points to the hierarchy. Per-path prompts make classification more targeted and context-specific, which can improve accuracy and nuance. The drawback is that multiple classifiers can add latency, so Anthropic recommends building the hierarchy on Haiku, the fastest model.

Now take a company with eight intents whose tickets are worded in endlessly different ways. Examples remain the most effective lever for performance, so the aim is to show Claude the right ones. Retrieval selects them per ticket from the database.

A third strategy addresses neither size nor variety. Accounting explicitly for expected edge cases targets the specific scenarios in which Claude might misclassify a ticket.